**Q: My understanding is that the Differentiation Overview in the ELA plan from `k12-lesson-differentiation` only cites standards by code and never quotes them in full. Correct?**

Correct, with a short gist beside each code. The `k12-lesson-differentiation` skill never pastes full standard text into the overview, because the target standard already appears verbatim in the plan's header. The overview is one short paragraph of at most 3 sentences: the approach, confirmation that the text is shared across all tiers, and the prerequisite and forward standards by code plus gist.

The skill uses Common Core (CCSS) where the state uses CCSS or CCSS-aligned standards, and draws on the state's vertical alignment when the state is known. A CCSS code used as a proxy for a non-CCSS state is footnoted.